If gap assignments, due-date reminders and NPRM (notice of proposed rulemaking) alerts are not posting from Anthropic's regulatory-legal plugin in claude-for-legal, the prerequisite to check is a Slack MCP server in the environment, since these owner notifications depend on one. Its absence does not stop the comment tracker or the gap tracker from working. The skills of regulatory-legal fall back to flagging ungated items in the status report.